Between 7 and 11 accuracy points came back on Claude Opus 5 with each of three separate deletions from a system prompt. The setting was Anthropic's August 2026 prompt-audit test, in which 44 support tickets were graded deterministically under prompts carrying habits from older models, namely Claude Opus 4.8 and Claude Sonnet 4.6. A developer auditing a migrated prompt for Claude Opus 5 can look for the same three items: a retired thinking setting, rules that contradict one another, and a hand-rolled scratchpad.